A documentation assistant is allowed `example.com` in both of its lists, yet it gets nothing from `www.example.com`.

Claude Managed Agents (beta) matches the two lists by different rules. On a web tool, the `allowed_domains` entry `example.com` covers the domain plus all its subdomains. In an environment's `allowed_hosts`, `example.com` matches that exact host only, while `*.example.com` matches every subdomain and skips `example.com` itself. A `limited` environment applies `allowed_hosts` to the web tools, so `www` is excluded.

An agent that needs the site and all of its subdomains gets both forms, shown here in Python:

```python
environment = client.beta.environments.create(
    name="docs-agent",
    config={
        "type": "cloud",
        "networking": {
            "type": "limited",
            "allowed_hosts": ["example.com", "*.example.com"],
        },
    },
)
```

If only particular hosts are needed, the developer lists them exactly, for instance `www.example.com`.